Deciding thoughtfully when AI should be used, and how, calls for lasting principles that go beyond prompts, short-lived tips and specific tools. Students who want to build that kind of judgment are the audience for a Claude Academy course that puts such principles at its center. That course is AI Fluency for Students, where AI Fluency means effective, efficient, ethical and safe use of AI.